**How to add a JSON schema to a Python Claude Agent SDK agent in the agent-sdk-workshop**

These steps convert one of the breakout agents in Anthropic's agent-sdk-workshop from prose answers to structured outputs, the Claude Agent SDK feature that returns JSON validated against your schema. The account-intelligence breakout is a natural fit because its briefings can feed a CRM integration.

**Step 1: Describe the output shape.** Write a standard Python dataclass; a TypedDict is the other option. The workshop's example is this:

```python
from dataclasses import dataclass, field

@dataclass
class AccountBriefing:
    account_id: str
    health: str              # "healthy" | "at-risk" | "upsell-opportunity"
    confidence: str          # "high" | "medium" | "low"
    positive_signals: list[str] = field(default_factory=list)
    risk_signals: list[str] = field(default_factory=list)
    recommended_play: str = ""
```

**Step 2: Name the schema in the breakout's configuration.** Add one new field to `config.py`:

```python
OUTPUT_SCHEMA = AccountBriefing
```

**Step 3: Hand it to the SDK.** The schema reaches the agent through `ClaudeAgentOptions`. Inside `_build_options()` in `agent_base.py`, add a block along these lines:

```python
output_schema = getattr(config, "OUTPUT_SCHEMA", None)
if output_schema:
    options_kwargs["output_schema"] = output_schema
```

**Step 4: Confirm the parameter name.** The `output_schema` key above is conceptual, and the real name may vary by SDK version. Open the Python SDK reference for `ClaudeAgentOptions`, search for "structured" or "schema", and use the name that the current docs give.

**Step 5: Run the agent again.** Compare the JSON result with the prose briefing that the agent returned before the change.